**Q: I sit in meetings all day. Are there any meeting-transcription tools among the businesses Anthropic lists as using Claude?**

Two entries in Anthropic's "Powered by Claude" directory, a curated list of businesses that use Claude, cover transcription. Highlight AI appears under both Communications and Data and analytics. Its listing describes a context-aware desktop assistant that automatically detects meetings and tasks, transcribes calls, and helps with writing and research. Otter.ai appears under Communications. It provides AI-powered transcription and meeting notes, automatically converting speech to text and generating summaries for meetings and conversations. Going by the listings, Otter.ai centers on transcripts and summaries, while Highlight AI also lists task detection and help with writing and research.